Which history edit hurts most? An audit of an agent on Claude Mythos 5.2 might turn up truncation, a size cap that drops media, and a lossy round trip through the app's own message types. Preserved thinking on the Claude API rejects or drops thinking after any of these. To compare them, note how many turns of reasoning each one costs, where it lives in the code, whether it was intended, and its `pattern`. Ordering the causes by that cost in turns gives the ranking called reasoning lost.